**Q: We serve skills from our MCP server. What does `--verify` in the Inspector CLI check, and what do the different exit codes mean?**

`--verify` works with the `skills/list` and `skills/get` methods of the MCP Inspector CLI. It runs the SEP-2640 conformance, digest and frontmatter checks and writes one JSON report per skill on stdout. Each kind of failure has its own exit code:

- `7`: a skill violates the checks.
- `8`: the read bounds stopped the run before every skill was checked. `--skill-catalog-max-skills` and `--skill-catalog-max-bytes` set those bounds.
- `13`: `skills/list` returned no skills to check, so a pass would be false.

```bash
mcp-inspector --cli <server> --method skills/list --verify
```

Replace `<server>` with your stdio command, URL, or `--config`/`--server` flags.